**Worked example: bringing a 70-person team into the Claude Console**

Priya is an Admin of her company's Claude Console organization, and she has a list of 70 colleagues to add. Her plan has to account for one limit: the invite text box accepts at most 50 email addresses. She therefore splits her list into a batch of 50 and a batch of 20.

Logged in as an Admin, she goes to platform.claude.com/settings/members, which is the Members page, and clicks "+ Invite" at the upper right. She pastes the first 50 addresses, one per line. Commas would have worked as separators too. Before sending anything, she opens the drop-down and selects the role these new users should have, since the Claude Console asks for the role at the moment of invitation. She then clicks "Send Invites" and repeats the sequence for the remaining 20 addresses.

Priya also posts a note to the team: look for an invitation email, and accept it within three weeks, because Console invitations expire after that period.

A day later she learns that one person on her list, Marco, will not be joining the project. He has not accepted yet, so she withdraws his invitation. She locates his "Pending" entry on the Members page and clicks the trash can icon to the right of it. When the "Revoke invitation?" modal appears, she clicks "Revoke" to confirm.